# Three Beta Helpers in the Anthropic Ruby SDK, Matched to Needs

**"I don't want to resend the whole history on every request."** Use a message thread. `client.beta.messages.thread` keeps the conversation on the server, and requests contain only new messages. It takes the params that `client.beta.messages.create` takes and stays idle until the first turn.

**"I need to introduce a tool partway through a conversation."** Use the `inline-tools-2026-09-15` beta and place a `tool_addition` block in a `role: :system` message. `GetWeather` and `Calculator` below are your own tool classes.

```ruby
message = client.beta.messages.create(
  model: "claude-sonnet-5-6",
  max_tokens: 1024,
  betas: ["inline-tools-2026-09-15"],
  tools: [GetWeather.new],
  messages: [
    {role: :user, content: "What's 15 * 7?"},
    {role: :system, content: [{type: :tool_addition, tool: {type: :tool_definition, definition: Calculator.new}}]}
  ]
)
```

Any form that is valid in `tools:` is valid as the `definition`. It is sent as the same tool definition, and `parsed` is set on its `tool_use` blocks in the same way. The SDK's tool runner doesn't call tools defined like this, only those in `tools:`.

**"My responses stop early and I want the full turn from one call."** Add `Anthropic::BetaAutoResumeMiddleware.new(max_resumes: 3)` to the `middleware:` list of `Anthropic::Client.new`. After a stop at `max_tokens`, the server timeout or `pause_turn`, it issues another request that continues the response.

**Using threads and auto-resume together.** A message thread resumes its turns within the middleware's limits, provided the middleware is added to `middleware` directly. Wrapped inside another middleware, it no longer makes threads resume, and tool runners ignore its limits. It also has no effect on requests that set `thread` themselves, on `count_tokens` or on batches. When one of those needs the `resumption-2026-10-08` beta, pass it in `betas`.